Rising for Justice built two artifacts, or interactive tools, for the Claude for Legal gallery, and both are based on D.C. law. Rent Ledger Reviewer helps attorneys find errors in a landlord's rent ledger when preparing an eviction case. Record-Sealing Screener helps attorneys assess whether a client's criminal record is eligible for sealing. A related gallery artifact, Record Clearance from The Access Project, helps legal aid teams work out whether a client's record can be cleared under their state's rules.